**Worked Example: One Feature Flag from Creation to Removal with the LaunchDarkly Plugin**

A developer is building a new checkout flow and wants to release it gradually behind a feature flag. She installs the LaunchDarkly plugin for Claude and signs in to LaunchDarkly when prompted. From then on she asks Claude for each thing she needs, and most of the requests below are examples from the plugin's listing.

**Creating the flag.** Her first request is "Create a flag for the new checkout flow and wrap the code in it." The plugin's CodeControl skills have Claude create a flag that follows the existing patterns of her codebase and wrap the new code in it.

**Choosing a metric.** She wants a way to measure the rollout. The plugin's metrics skills help her pick the right metric for an experiment or rollout, create that metric, and add the `track()` call to her code.

**Rolling out.** Next she asks, "Roll out new-checkout to 10% of users in production." This falls under Claude's management of targeting, rules, and progressive rollouts, which CodeControl covers in each environment.

**Cleaning up.** Later she asks, "Which flags are stale and safe to remove?" Claude audits the project for flags that are stale or fully launched, and it can remove finished flags from the code. According to the listing, the removal uses LaunchDarkly as the source of truth so that production behavior doesn't change.

As an alternative to describing a task in words, she could have invoked a skill directly as `/launchdarkly:<skill-name>`.